Capping how much a cost code can spend in Claude, fixing a typo by renaming a code, dividing spend across tags, or labeling one chat or session on its own are all things an Enterprise administrator might look for. None of the four is part of the beta of project tags, the Claude Enterprise feature that attaches codes to whole projects for spend reporting. Since neither tags nor values can be renamed in the beta, a name like `client_matter` should be checked before the tag is created.